**Creating, fetching and changing a beta deployment with the Anthropic Go SDK**

One type, `*anthropic.BetaManagedAgentsDeployment`, comes back whether a Go program creates a deployment, fetches it or changes it. Creation is a POST to the collection /v1/deployments. Fetching is a GET to /v1/deployments/{deployment_id}, and changing is a POST to that same per-deployment path. The matching beta methods are `New`, `Get` and `Update` on `client.Beta.Deployments`, each with its own params struct.

```go
client.Beta.Deployments.New(ctx context.Context, params anthropic.BetaDeploymentNewParams) (*anthropic.BetaManagedAgentsDeployment, error)
client.Beta.Deployments.Get(ctx context.Context, deploymentID string, query anthropic.BetaDeploymentGetParams) (*anthropic.BetaManagedAgentsDeployment, error)
client.Beta.Deployments.Update(ctx context.Context, deploymentID string, params anthropic.BetaDeploymentUpdateParams) (*anthropic.BetaManagedAgentsDeployment, error)
```